**My understanding is that the Merchant Center piece of Windsor.ai for Shopping Feeds is read-only reporting. Is that so?**

It does more than read. The `google-merchant-center` skill in the Windsor.ai for Shopping Feeds plugin for Claude is described as analyzing and also updating Google Merchant Center products through Windsor.ai. It is meant for cases where a user asks about their Merchant Center product feed or about their Shopping results. On the reporting side, those results include clicks, impressions and CTR (click-through rate) by product.